Two threads served by different models cost according to their own served model, yet both draw on the same allowance in a Claude Managed Agents (beta) session. When that allowance is being used up, each thread pauses on its own, independently of the rest. The allowance is the session budget, a single cap across all the session's threads. Enter it in cents: a $5 cap is written "500".